**Seeing the call behind Claude's summary**

Sofia, a skeptical tech lead, watched Claude Code print three tidy dice results. She wants proof that they came from her team's server, and a formatted summary doesn't show her the call itself.

The server is an MCP server, a program that gives Claude tools it can call, registered in Claude Code as `quickstart`. To see the actual tool call, she runs the same `claude -p` single prompt with streaming JSON output. `--output-format stream-json` needs `--verbose` alongside it, so she passes both:

```bash
claude -p "Roll three 20-sided dice using the quickstart server and tell me each roll and the total." \
  --allowedTools "mcp__quickstart__roll_dice" \
  --output-format stream-json --verbose
```

The `--allowedTools` flag lets Claude call the tool without asking. The output includes a `tool_use` block with the arguments Claude chose and a `tool_result` block with the text her server returned.